Temporary causes of built-in SSH client use in Claude Desktop on Windows don't keep a new host on that client. There are three:

* At this launch, the configuration from the Enterprise Admin Console or a bootstrap server hasn't loaded yet.
* The app's record of earlier connections can't be read.
* Windows won't start `ssh.exe`, or no answer comes from the program in `sshClientPath`.

They are the exception to the rule that, with `sshTransport` unset or `auto`, a host reached only with the built-in client stays on it.